**When a publish also edits the file**

Claude Code can change the file behind an artifact (an interactive page published from your session to claude.ai) without an `Edit` or `Write` call. For a small change, Claude may fold the edit into the act of publishing. A publish prompt signals this with a sentence such as `Also makes 1 edit to that file on disk.` The name for this behavior is a one-step update. Artifacts are part of the Pro, Max, Ultra, Team, and Enterprise plans.